An unused certificate authority (CA) on a Claude Enterprise MCP tunnel can be revoked, and the tunnel's setup can be run another time. The CA is one of the tunnel credentials: it signs the server certificate of `mcp-proxy`, the proxy that routes claude.ai requests to private Model Context Protocol (MCP) servers. Revoking an unused CA and rerunning setup are together known as setup repairs.